A hotel group's room-allocation assistant runs Claude Sonnet 4.6 with a set reasoning allowance. Its config file has a status flag for every pairing of model and cloud, and the developer is tired of maintaining that grid.

The grid can shrink to two short lists. For extended thinking (`thinking.type: "enabled"` with `budget_tokens` on the Messages API), a model's status never changes from one platform to another. Wherever they appear, Claude Opus 4.6 and Claude Sonnet 4.6 are deprecated, and Claude Opus 4.5 and Claude Haiku 4.5 are available. One list can therefore map model to status.

The second list records which models each platform names, the only thing that varies. Amazon Bedrock (bedrock-runtime) names all four, for example, while the other Amazon Bedrock offering names only Claude Haiku 4.5. Extended thinking is itself a legacy feature, and adaptive thinking is the choice on any model that accepts both.